A script that resumes a Claude Code session with `claude -p`, or an application that does so through the Agent SDK, can see two outcomes when the session can't return to its git worktree (its isolated working directory). In one, the run proceeds with no worktree isolation, and Claude Code marks this by printing a `Notice:` message on stderr. In the other, the resume is refused and Claude Code stops, and the printed message carries the `Error:` prefix.